**Timeline: Code with Claude dates, applications and livestreams**

Code with Claude is Anthropic's series of developer events. Every event in the series offers a day of hands-on workshops, live demonstrations of new capabilities, and conversations with the teams behind Claude. The dates below come from Anthropic's event page for Code with Claude Tokyo.

- **Before early April.** Space was limited and attendance was by application. The Tokyo page stated that applications were already closed.
- **Early April.** Accepted attendees were to be notified by email, according to the Tokyo page.
- **May 6.** The San Francisco event was set for this date, and Anthropic announced that it would be livestreamed.
- **19 May.** The London event was set for this date, also with a livestream announced.
- **10 June 2026.** Code with Claude Tokyo was scheduled for this day in Tokyo, the third of the events that Anthropic said it would livestream.

Watching a livestream required registration. Anthropic invited people to register for access and said that it would send details closer to the event.

Neither way of taking part carries a fee. The Tokyo page stated that "both in-person attendance and the livestream access are free." The constraint on attending was therefore limited space and acceptance of an application, and price played no part in it.